Oskar leads a small team that has finished planning in-app support for an iPhone product. Two follow-up questions come up at standup: one engineer wants to build an app that runs inside the Zoom client, and another needs to sort out sign-in and identity. Oskar wants to know where the guidance continues.

The `contact-center/ios` skill, which covers the Zoom Contact Center SDK for iOS in the partner-built Zoom plugin for Claude, names two common chains to other skills in the same plugin:

- For Contact Center apps in the Zoom client, it points to the `zoom-apps-sdk` skill at `../../zoom-apps-sdk/SKILL.md`.
- For OAuth and identity, it points to the `oauth` skill at `../../oauth/SKILL.md`.

Oskar can send the first engineer to `zoom-apps-sdk` and the second to `oauth`.